**A settings switch for async mode mid-conversation**

*Our product manager wants a switch in the chat UI so that users can flip a Claude Managed Agents conversation between "wait for tools" and "keep going." I figured I'd send a session update with `async_tools`. Will that work?*

It won't. On a session, `async_tools` is create-only, and no session update turns async tools on or off. The field controls whether the agent can keep working while its tool calls run, and the value chosen at creation stays for that session. This holds in both directions: you can't enable it late, and you can't disable it once enabled. Your switch can only determine how the next session is created.